**Q: We're about to move from a chat prototype to an agent that chains several tool calls on the Claude API. Anything in the tool definitions we should change first?**

Consider setting `strict: true` on your tools. Building agentic workflows is one of the cases that strict tool use is meant for, because a reliable agentic system requires guaranteed schema conformance: every call's arguments have to match the JSON Schema that the receiving function expects. A non-strict tool can get `"2"` instead of `2`, or a call that lacks a required field, and the result is a runtime error in your function. On supported models such as `claude-opus-5-6`, strict mode guarantees type-safe parameters when the stop reason is `tool_use`. If your agent uses the `computer_toolset_20260801` or `browser_toolset_20260801` entries, leave the flag off those two, since setting it there gets the request rejected.